`user_consent_recorded` is the activity type in Anthropic's Compliance API feed (`GET /v1/compliance/activities`) that records a user granting a consent for a specific entity, for example consumer health consent for an MCP (Model Context Protocol) server. It has three required string fields: `consent_type`, `entity_id` and `entity_type`. The `consent_type` field says what was consented to. One example value is `commercial_terms`, used when the organization's primary owner accepted the Commercial Terms.